A studio builds an interactive fiction game and runs different story modes on Claude Fable 5.2, Claude Fable 5.1 and Claude Fable 5. When a scene request is declined, the team wants another model to pick it up, and they hope to share one backup setting across all three modes.

On the Claude API, a `fallbacks` list may contain only permitted fallback models of the requested model, meaning the models allowed to take over its refusals. The same applies to a retry that redeems fallback credit.

* Claude Fable 5.2: `claude-fable-5-1`, `claude-opus-5`, `claude-opus-4-8`
* Claude Fable 5.1: `claude-opus-5`, `claude-opus-4-8`
* Claude Fable 5: `claude-opus-5`, `claude-opus-4-8`

A shared setting can therefore use `claude-opus-5` and `claude-opus-4-8`, which all three permit. Among these three, only requests to Claude Fable 5.2 may name `claude-fable-5-1`.